Creating Claude Managed Agents sessions and agents, running reviewer sessions, interrupting sessions and freeing refused sessions' work items all depend on one credential in the openshell-policy reference. Neither the dispatcher on the sandbox host nor any NVIDIA OpenShell sandbox ever receives it. Its holders are `ant apply`, the demo, the kill-switch commands `agentpolicy stop` and `resume`, and the reviewer service (in `claude` mode, and so its circuit breaker can interrupt sessions). This is the operator's own API credential, supplied through `ant auth login` or `ANTHROPIC_API_KEY`.